**Protection against removing an active Claude Tag channel**

So that a Slack channel still in use is not removed by accident, the beta Claude Tag API blocks `DELETE /v1/organizations/claude_tag/slack_channels/{id}` (Remove Slack Channel) for as long as the channel's resolved `enabled` setting is `true`. The resolved value is the one shown by a read with `include_inherited=true`, so an inherited `true` counts too. A caller first sets `enabled` to `false` on the channel and then removes it. Until that is done, the response is a 400 whose `error.details.error_code` is `slack_channel_enabled`.